**Probe request came back 400. Retry, or fall back to `initialize`?**

The response body decides. This applies to a Model Context Protocol (MCP) Streamable HTTP client (revision 2026-07-28) that supports both modern per-request-metadata versions and a legacy version with an `initialize` handshake, and that tried a modern request first.

- **The body holds a recognized modern JSON-RPC error.** The server speaks a modern version of MCP, so do not fall back. Retry with one of the versions the server advertises in `supported`, or correct the request.
- **The body is empty, or is not a recognized modern JSON-RPC error.** Fall back to `initialize`, and keep using the legacy version for subsequent requests.